Saved data can vanish from an iPhone or iPad widget made by Claude after the app it uses is disconnected or that app's connector is switched off. Where a scheduled task delivers the app's content, the loss happens if Claude listed the app in the widget too. Disconnecting doesn't halt the task, and reconnecting the app and then opening the Claude app restores the task's last content. This is the behavior of custom widgets in Claude for iOS, a beta feature for Pro, Max, and Ultra plans.